When an app walks through the content of a Claude Messages API response in order, it may meet a separate block of type `"thinking"` directly followed by a `"tool_use"` block. With the beta setting `thinking.display` at `"updates"` on a model such as Claude Fable 5.2, a thinking block with text in that spot describes the call that comes right after it. That block is a progress update: a note for the user on what Claude found and does next, delivered as its own thinking block.